Experimenting with one session's setup without versioning the agent behind it can happen at either of two moments in the Claude Managed Agents beta. Both leave the agent object as it was, and no new agent version appears. At creation time, the `agent` field takes the `agent_with_overrides` form. Later, provided the session is `idle`, its tool list and MCP server list can be replaced by passing `agent.tools` and `agent.mcp_servers` to `sessions.update()`.